**A trial run can commit the bucket**

A workspace set up only to try Enterprise Frontier Safeguards still ties the bucket that it uses to its organization. The rule in this Claude Platform beta is that the tie forms once any workspace uses the bucket, and you should regard it as permanent. Choose the customer-owned bucket for such a trial knowing that it will stay with that organization.